Lucía inherited a work Mac with several copies of Xcode in the Applications folder. Before she asks Claude to run her company's delivery app on a simulated iPhone, she wants to know which copy will be used, without changing anything.

One Terminal command answers that. The iOS Simulator pane in Claude Code Desktop, a public beta on macOS that streams an app from Apple's iOS Simulator beside the conversation, uses the Xcode install that `xcode-select` points at. To see the current selection, she runs:

```bash
xcode-select -p
```

The output is the Developer folder of the selected install, for example:

```text
/Applications/Xcode-26.4.app/Contents/Developer
```

In that example, the path shows that `Xcode-26.4.app` is the selected install and therefore the one that the pane uses.